CMEK (customer-managed encryption keys) setup for Claude Platform on AWS is the procedure in which you create an AWS KMS key inside your own AWS account and then attach it to a workspace. It is meant for organizations whose Claude Console sidebar displays **Account managed by AWS**. When that label is missing from the sidebar, a different procedure applies, called "Set up CMEK with AWS KMS."